`agents.update()` called without `version` in Claude Managed Agents skips the optimistic-concurrency check and applies the change unconditionally. When two such updates to the same agent overlap, the most recent one silently replaces the other, and neither caller receives an error. This mode fits a hand-rolled sync loop that owns the agent, for example a CI script pushing checked-in agent definitions. Interactive callers are better served by supplying `version`, which is the recommended default.